Railway calls itself "the all-in-one intelligent cloud provider for developers" in its Claude Marketplace listing. A developer starts by bringing code or picking a template. Railway then builds, deploys, networks and scales the project, and it does so on infrastructure that Railway runs itself. The company's stated division of labor is that it focuses on the infrastructure so the developer can focus on building.